A patent-illustration service lets each corporate client pick a model from a dropdown. Some models come with a condition that data be retained, and the developer wants a note on the client's page showing whether that client's approval covers using them.

For a platform offering Enterprise Frontier Safeguards (EFS) on Claude Platform, the matching entry is `data_retention_exemption`. This feature lets the customer's traffic use models that normally require data retention. It is in `programs.efs.features`, returned when the customer's user profile is retrieved with `GET /v1/user_profiles/{id}`:

```json
"data_retention_exemption": { "status": "active" }
```

Its `status` is `active` or `inactive`. The note should read this value directly, because a feature can become `inactive` while the overall `programs.efs.status` stays `active`.